Twelve tools let Claude act on the digital flipbooks in a user's Flipsnack account. Six have names that begin with `collection_get_`: `collection_get_collection`, `collection_get_embed`, `collection_get_list`, `collection_get_permissions`, `collection_get_reader_stats` and `collection_get_stats`. Five more share the `collection_` prefix: `collection_create`, `collection_delete`, `collection_send_email`, `collection_set_permissions` and `collection_update`. The remaining one is `user_get_stats`. Together they form the tool set of the Flipsnack connector in the Claude marketplace.